**Controlling what commands write to GitHub, GitLab and similar hosts**

You may want Claude Code to ask first, or refuse outright, when a command writes to a repository on GitHub, GitLab, Bitbucket, Gitea or Forgejo. In the macOS sandbox, version 2.1.361 (January 6, 2027) made that possible with a new permission rule. To cover public repositories, write it like this:

```
WriteToRepository(*, visibility:public)
```

The rule's name is `WriteToRepository`, and it was introduced for the macOS sandbox specifically.